A typo in a model name looks like an unused model in the beta Usage and Cost Analytics API on Claude Platform: the request raises no error, and the misspelled value matches no usage. Before concluding that a model saw no traffic, compare the spelling in the URL with the real ID. Over direct HTTP, each value is its own bracketed entry, so two models are written `models[]=claude-sonnet-5&models[]=claude-opus-5-6`.